A language-tutoring app uses two models on the Claude API: `claude-sonnet-4-20250514` for chat practice and `claude-opus-4-20250514` for grading essays. A contractor reviving the app finds both features broken and is about to point the two settings at a single new model name.

The shared failure has one cause. Claude Sonnet 4 and Claude Opus 4 were deprecated together on April 14, 2026 and retired together on June 15, 2026, and requests to retired models fail.

Their recommended replacements differ, though. Claude Sonnet 4 maps to `claude-sonnet-5-5`, and Claude Opus 4 maps to `claude-opus-4-8`. To follow Anthropic's recommendations, the contractor sets chat practice to `claude-sonnet-5-5` and essay grading to `claude-opus-4-8`, then tests each feature on its new model.